# Decision guide: adding server-side fallback to a streaming app

**Does the feature match the need?** Server-side fallback fits an app that wants the API itself to retry a refused request on another model. The retry happens inside the original call, and one response comes back.

**Is the platform covered?** The feature is in beta on the Claude API and on Claude Models on Google Cloud (Anthropic managed). It requires the beta header `server-side-fallback-2026-07-01`.

**Is the model covered?** Ten models support it: `claude-opus-5-6`, `claude-opus-5-5`, `claude-opus-5`, `claude-sonnet-5-6`, `claude-sonnet-5-5`, `claude-fable-5-2`, `claude-fable-5-1`, `claude-fable-5`, `claude-mythos-5-2` and `claude-mythos-5-1`.

**What does the request look like?** In the Python SDK, the call goes through the beta namespace and returns events to iterate over:

```python
import anthropic

client = anthropic.Anthropic()

stream = client.beta.messages.create(
    model="claude-opus-5-6",
    max_tokens=1024,
    fallbacks="default",
    messages=[
        {"role": "user", "content": "How do I prevent buffer overflows in C?"},
    ],
    betas=["server-side-fallback-2026-07-01"],
    stream=True,
)

for event in stream:
    print(event.type)
```

**Does the app label or log the author of a reply?** If so, it must follow the handover, since another model can step in after the first text has arrived. Begin with `event.message.model` from `message_start`, and overwrite it with `block.to.model` whenever a `content_block_start` event brings a block of type `fallback`.

**Does the display need to clear text at a handover?** It does not. The fallback model carries on from what was streamed. The case that calls for discarding text is a `refusal` stop reason, which means no model answered.